# Slack channels and Slack workspaces in the Claude Tag API compared

The Claude Tag beta API manages two Slack objects with parallel endpoints. Both must be set up for Claude Tag before they appear in a listing.

| | Channels | Workspaces |
|---|---|---|
| List | `GET /v1/organizations/claude_tag/slack_channels` | `GET /v1/organizations/claude_tag/slack_workspaces` |
| Coverage | Set-up channels of one workspace | Set-up workspaces the organization owns |
| Order | Newest first by `created_at` | Newest first by `created_at` |
| Lookup | `slack_channel_id` | `slack_workspace_id` |
| Update | `POST /v1/organizations/claude_tag/slack_channels/{id}` | `POST /v1/organizations/claude_tag/slack_workspaces/{id}` |

The channel list is not a directory of everything in Slack. Channels that are not set up are omitted, and the complete list of a workspace's channels stays with Slack.

Each lookup parameter takes a Slack identifier and narrows `data` to one item, or leaves it empty when that item is not set up. A channel lookup also ignores `limit` and `page`.

Slack Enterprise Grid affects both lists. Listing the channels of a workspace that the organization owns only through a Grid returns 404 until that workspace is set up. On the workspace list, a workspace of a Grid that the organization has connected returns 404 until it is set up.

The two update endpoints follow identical rules. They are partial: an omitted setting keeps its value, and a setting sent as null is cleared so that the channel or workspace inherits it. A single refused value means that none of the request's settings is stored. The difference is on the channel side, where a group direct message takes no settings and an update of one returns 400.